Kwame's competitor material is scattered: the product overview is in Documents, last quarter's positioning PDF is in Downloads, and screenshots of a rival's pricing sit on the desktop. He wants Claude to use all of it and leave the results where he can find them.

Claude Cowork handles this through a working folder, a single folder on his machine that he points Claude at in Cowork's chat bar. He drags the files into one place:

```
Product / competitive / q2
  our-product-overview.docx
  positioning-one-pager-q1.pdf
  acme-pricing-apr.png          (optional)
  northwind-onboarding-01.png   (optional)
```

The product overview doc and last quarter's positioning one-pager go in, along with any competitor screenshots or pricing PDFs already collected, which are optional extras. For a competitive teardown, Claude reads from that folder and writes the feature and positioning matrix and the gap brief back to it.